Omar, a computational biologist, notices that his AI chats help only while he is sitting at the keyboard. He asks, waits, reads, asks again. When he steps into a meeting, the work stops.

AI Fluency for Scientists (beta), a Claude Academy course, describes exactly this limit: in a chat you direct every step, so the AI saves you time only while you are there. Its section "Learn to work agentically" teaches the alternative, which is handing over a whole workflow and knowing whether the result can be trusted.

Omar would finish that section with two things. One is a tested skill that does part of his work the way he would do it. The other is an agent that reports on his field every week.